**Troubleshooting: a Claude API agent loses its prompt cache mid-session**

**Symptom.** A multi-turn agent on the Claude API benefits from prompt caching at first, then stops reusing its cached prefix partway through a session. Prompt caching works by prefix match, so check whether the harness (your code that runs the agent loop) made one of these three changes.

**Cause 1: the system prompt was edited.** Changing it mid-session invalidates the cache. On models that support mid-conversation system messages, leave the prompt alone and append a `{"role": "system", ...}` message to `messages[]`. No beta header is required, and the cached prefix is untouched. Such models read the message as an instruction with operator authority, not as user text. For a model without that support, put the instruction in a `<system-reminder>` text block inside the user turn.

**Cause 2: the model was switched.** Moving the session to a cheaper model for one step invalidates the cache too. Hold the main loop on a single model and hand the sub-task to a subagent that runs the cheaper one. On Managed Agents, this subagent is an entry in the `multiagent` roster.

**Cause 3: the tool list changed.** Adding or removing tools has the same effect. Use tool search, the feature in which Claude searches the tool set and loads relevant schemas. It appends schemas without swapping existing ones, which preserves the prefix.

**If none of these applies,** review the cache breakpoints. The recommended multi-turn setup is one explicit breakpoint on the static system prefix, together with top-level automatic caching for the conversation tail where automatic caching is available.